Capture and annotation for the Browser pane was added to Code in Claude Desktop v1.25927.0 (2026-08-04). The feature takes an image of the page that the Browser pane is currently showing and lets the user mark it up. The resulting image can then be attached to chat. External sites are included among the pages that can be captured.